**Timeline: Claude models and Figma Make**

Figma Make is Figma's Claude-powered product for creating interactive prototypes and apps. Anthropic's case study of Figma describes several stages in how Claude models shaped it, without attaching dates to them.

**The breakthrough: Claude Sonnet.** The Figma team pointed to Claude Sonnet, with no version specified, as the moment when code generation became good enough to make its vision for Figma Make possible.

**Successive updates.** The team saw improvements with each Claude update. Holly Li, product manager for Figma Make, said: "A prompt now generates sophisticated designs with gradients, varied typography, and thoughtful motion."

**Claude Sonnet 4.5.** Figma CEO Dylan Field called Sonnet 4.5 "a very impressive model" and said Figma was impressed by how much it can plan ahead and reason about complex codebases. He singled out the round trip between Figma Design and Figma Make, in which designs are copied in, working prototypes are generated, and those prototypes are brought into the design canvas for further iteration and side-by-side comparison. "We had no idea how much better this round trip would get with Sonnet 4.5... it's been a very happy surprise," he said.

**The experimental models setting.** Figma introduced a setting that gives users access to the latest model releases as soon as they are available in Figma Make. Claude Opus 4.6, which was new when the case study described it, was among those releases.

**Claude Opus 4.6.** Loredana Crisan, Chief Design Officer at Figma, said the model "generates complex, interactive apps and prototypes in Figma Make with an impressive creative range." She added that Opus 4.6 translates detailed designs and multi-layered tasks into code on the first try.